**Decision guide: is exam-forecast the right tool?**

Exam-forecast is a skill in the law-student plugin of Anthropic's claude-for-legal repository. It reads past exams and suggests how to weight review time. These situations determine whether it will help and how far to trust it.

**You are preparing for the bar.** The skill is irrelevant here. It is built for class-specific finals, and it notes that bar prep, which the bar-prep-questions skill handles, has its own forecast model.

**You want to know the actual questions.** Exam-forecast will not supply them. In its words, past exams show patterns and "they don't show you tomorrow's prompt."

**You have no prior exams from this professor.** No forecast is possible. The skill falls back to "here's what the syllabus covers, study that."

**You have 1-2 past exams.** The skill does not work reliably on so little and flags the sample as thin, the rating for anything under 3 exams.

**You have 3-5 past exams.** Sample confidence is rated moderate.

**You have 6 or more.** Sample confidence is rated strong.

**You found another exam after the first run.** Run the skill again. Forecasts are versioned, so an exam obtained mid-semester leads to a re-run with the new result appended. The skill tells Claude to write forecasts to a dated file in a folder for the class:

```
~/.claude/plugins/config/claude-for-legal/law-student/exam-forecasts/[class]/forecast-[YYYY-MM-DD].md
```

Because the rating depends on the count, an added exam can change it: a third exam moves a thin sample to moderate, and a sixth moves a moderate one to strong.